**`thread` is optional, and slow async tools are a reason to skip it**

`thread`, the beta request field that makes the Claude Messages API store a conversation briefly so that later requests carry only new messages, stops paying off when async tool calls usually finish after the thread has expired. Each such late result would return a 404 and force a full replay. If that describes most of your late results, leave the field out and send the complete conversation on every request.

```python
reply = client.beta.messages.create(
    model="claude-opus-5-6", max_tokens=16000,
    system=SYSTEM,
    tools=TOOLS,                      # your tool definitions
    messages=history + new_messages,  # whole conversation, no thread field
)
```